**Q: So I've been treating `created_by` on a Bedrock memory store as a plain username string, and the same goes for `backend`. Is that what the Claude Managed Agents archive call gives back?**

Both are nested objects in the example response of the beta endpoint `POST /anthropic/v1/memory_stores/{memory_store_id}/archive` on Amazon Bedrock:

```json
{
  "backend": {
    "type": "managed"
  },
  "created_by": {
    "arn": "arn:aws:iam::111122223333:role/ExampleRole",
    "role_id": "AROAEXAMPLEID",
    "type": "role_actor"
  }
}
```

Here `backend` holds a single `type` key set to `"managed"`. The `created_by` object identifies an AWS IAM role with three keys: `arn` gives the role's ARN, `role_id` gives its ID, and `type` is `"role_actor"`. These two fields are excerpted from the larger memory store object that the endpoint returns. Calling the endpoint archives the store, which can't be undone.